**Q: I'm a seventh-grade teacher trying the `k12-lesson-plan-creation` skill. How much math should I expect in the investigation part of a science lesson, and what will the plan tell me to watch for?**

Expect math to be central. In the grades 6–8 science structure of Anthropic's skill, the 20–25 minute Investigation is a quantitative investigation or data analysis, using graphs, rates, proportions and computational models as appropriate. Students should analyze, interpret and make sense of data rather than just record it. The SEP (science and engineering practice) is assigned explicitly. The plan names at least three look-fors, with specific behaviors and teacher moves for both the SEP in use and the foregrounded crosscutting concept (CCC).